The Anthropic Cyber Defender Program Requirements govern organizations approved to offer managed services or constrained products through the Cyber Verification Program. When a Constrained Offering makes a Program Model available at the Red Team Access tier, it needs a formal review for productizing with Red Team Access capability. The Customer, meaning the approved organization, must also meet any added requirements that Anthropic sends in writing. Anthropic provides those product-dependent requirements before it issues the Offering Approval, and the Customer has to keep meeting them afterward. Version 1.0 of these rules has an effective date of November 16, 2026.